Staring at an empty editor, a solo developer is trying to write the first instructions for a tool that has Claude draft real estate listings from an agent's notes. He knows what a good listing looks like and has samples to test with, but he has nothing written to iterate on.

The Claude Cookbook has a recipe for this gap: the metaprompt, a prompt generator notebook that produces a first draft prompt. It lives at `misc/metaprompt.ipynb` in the `anthropics/claude-cookbooks` GitHub repository and opens in Google Colab at this address:

```
https://colab.research.google.com/github/anthropics/claude-cookbooks/blob/main/misc/metaprompt.ipynb
```

A first draft is one of three things that Anthropic's prompt engineering guide expects up front, along with success criteria and empirical tests. Once the notebook has generated a draft for the listing tool, he has something concrete to test and improve.